**Telling the add-in where users log in**

Tomás built an MCP server for his publishing house's style database, and editors will use it from Claude for Word, deployed through an LLM gateway. His login system works, but nothing on the server says where that login system lives.

The Claude for M365 add-ins on third-party platforms locate the authorization server through OAuth metadata. For a connector (a remote MCP server) that offers "Connect", Tomás has two options:

- Name the authorization server in OAuth protected-resource metadata, as in RFC 9728.
- Serve authorization-server metadata, as in RFC 8414, at `/.well-known/oauth-authorization-server` on the MCP server's own origin.

Either one meets the metadata requirement. If his server is `https://mcp.example.com/mcp` and he takes the second option, the metadata belongs at `https://mcp.example.com/.well-known/oauth-authorization-server`. The remaining sign-in requirements, such as HTTPS, open registration and CORS, still apply.